A customer-success manager at a podcast-editing company asks engineering to move one media client to a fresh Claude identity. Engineering did the same for that client twelve days ago, during an account cleanup.

The company offers Enterprise Frontier Safeguards (EFS) to its end customers, the businesses that use its product, and the identity in question is the client's user profile, whose ID is sent on each request. Under EFS requirements, an end customer's user profile shouldn't change. When a change is needed, the limit is once in any 30-day period.

A second change twelve days after the first would fall inside one 30-day period, so engineering declines for now and leaves the client on its current user profile. Even after that period passes, keeping the profile as it is remains the default.